**Which address do the spans go to?**

A site reliability engineer named Wen is writing routing rules for her gateway and needs the exact address at which Claude API trace data will arrive. She inherited the setup and doesn't know what was registered.

The telemetry destination object in the Claude API (beta), which describes a registered OpenTelemetry endpoint, settles the question through `traces.endpoint_url`. There are two cases:

- If it holds a URL, the API posts traces to that full URL, exactly as registered, and appends nothing.
- If it is `null`, the destination has no traces URL of its own. The API then posts to the destination's top-level `endpoint_url` with `/v1/traces` appended.

Wen's destination shows `endpoint_url` as `https://gateway.example.com` and `traces.endpoint_url` as `null`. Her gateway rule therefore has to accept traces at `https://gateway.example.com/v1/traces`.